**Timeline of a template build under the 3-statement-model skill**

A user asks Claude to complete a partially filled IS/BS/CF framework. Requests like this, to fill in, complete or populate a 3-statement model template, trigger the 3-statement-model skill at `plugins/agent-plugins/model-builder/skills/3-statement-model/SKILL.md` in the anthropics/financial-services repository. Its job is to populate the template with proper linkages between the Income Statement (IS), Balance Sheet (BS) and Cash Flow Statement (CF), and it prescribes five stops for user confirmation.

**Preparation.** Since tab names and organization vary, Claude is to review all tabs: which ones exist, which are specific to this template, how they depend on each other (for example, which schedules feed the main statements), and where input cells and formula cells sit.

**Checkpoint 1, after mapping.** The user sees the identified tabs and sections and confirms them before any cell is touched.

**Checkpoint 2, after historicals.** The user sees the historical block and confirms that values and periods match the source data.

**Checkpoint 3, after IS projections.** Claude runs the subtotal checks, shows the projected Income Statement and gets confirmation before starting the Balance Sheet.

**Checkpoint 4, after the BS.** The balance check, Assets = Liabilities + Equity, is shown for every period, with confirmation before the Cash Flow Statement begins.

**Checkpoint 5, after the CF.** The cash tie-out is shown, meaning CF ending cash equals BS cash, and the user confirms before the model is finalized.

The skill rules out skipping these stops. Claude is told not to populate the whole model end-to-end and present it complete, but to break at each statement, show the work and catch errors early.